**Older PostgreSQL support and rejecting a pending sign-in**

PostgreSQL 11 became the oldest supported version on October 5, 2026, replacing the earlier floor of 14. On the same date, a person looking at the sign-in approval page could end a pending sign-in by pressing Deny, after which the waiting terminal stopped in a matter of seconds. Both updates came with Claude Code 2.1.290 and applied to the Claude apps gateway.